**We want our Claude MCP tunnel running on three VMs for availability. I assume each machine needs its own token and its own certificate?**

No, one set of credentials covers them all. For MCP tunnels on Claude Platform, which are in research preview, a Docker Compose deployment is replicated by reusing the same tunnel token and the same certificates on every replica. Copy the whole `mcp-tunnel/` deployment directory to each host, set `TUNNEL_TOKEN` (the environment variable holding the tunnel token) on that host, and start the stack. For a deployment with programmatic access, that looks like this on each VM:

```bash
cd mcp-tunnel
export TUNNEL_TOKEN=$(sudo cat data/tunnel-token)
docker compose up -d
```

A manually provisioned deployment uses the token copied from the Claude Console for the export.